**Error classes exported by `claude_agent_sdk`**

`ClaudeSDKError` is the base error of the Claude Agent SDK for Python, and five more specific classes can be imported with it from `claude_agent_sdk`. `CLINotFoundError` means Claude Code is not installed, and `CLIConnectionError` covers connection issues. `ProcessError` signals a failed process and exposes the exit code as `e.exit_code`. `ResultError`, a subclass of `ProcessError`, means the run ended with an error result. `CLIJSONDecodeError` reports JSON parsing issues.

```python
from claude_agent_sdk import (
    ClaudeSDKError,
    CLINotFoundError,
    CLIConnectionError,
    ProcessError,
    ResultError,
    CLIJSONDecodeError,
)
```